**Q: I do a lot of literature reviews, and a colleague told me the Firecrawl plugin for Claude has tools made specifically for academic papers. Is that true?**

Your colleague is right. Among the 13 tools on its Claude marketplace listing, the Firecrawl plugin has four research-paper tools, all sharing the `firecrawl_research_` prefix:

- `firecrawl_research_search_papers`
- `firecrawl_research_inspect_paper`
- `firecrawl_research_read_paper`
- `firecrawl_research_related_papers`

Their names point to searching for papers, inspecting a paper, reading a paper and related papers. They match the listing's statement that Firecrawl helps users research scientific papers, and they sit apart from the plugin's `firecrawl_search` tool and its `firecrawl_developer_search` tool.